**An analytics dashboard with blank emails after moving to Claude API `2026-10-21`**

A dashboard that joins per-user usage or cost reports on `actor.email` finds no such field once its requests use API version `2026-10-21`, and one that iterates over `summaries` in an activity summaries response finds nothing under that key. The Claude Enterprise Analytics API stopped returning those old names in this version. The email is now read from `actor.email_address`, and the activity summaries are read from `data`.